The ASGI lifespan shutdown is one place to await `shutdown()`, the function that cancels in-flight work in a Python webhook-triggered worker for Claude Managed Agents self-hosted sandboxes (beta). In FastAPI, it is the code after `yield` in the lifespan, and uvicorn runs it on SIGTERM. Because uvicorn first lets open requests finish, set `--timeout-graceful-shutdown` to bound that wait. The function to await, where `inflight` is the set of running tasks:

```python
async def shutdown() -> None:
    for task in inflight:
        task.cancel()
    await asyncio.gather(*inflight, return_exceptions=True)
```